**Q: Where does `/semester-handoff` get its information about our clinic and cases?**

The `/semester-handoff` skill in Anthropic's legal-clinic plugin loads context from files under `~/.claude/plugins/config/claude-for-legal/legal-clinic/`. Three of them are named:

- `CLAUDE.md` supplies the clinic profile, semester dates, practice areas and supervision style.
- `deadlines.yaml` supplies all active deadlines, grouped by case.
- `client-comms/[case-id]/log.md`, one per case, supplies the communications history.

Beyond those config files, the skill draws on the case files and intake summaries that the clinic maintains, and on the student roster, which shows who owns which case going into the handoff.